Clearing a Security posture attestation in claude.ai deletes its comment even when that comment is hidden. An attestation might have a hidden comment if it was made before data-handling settings that block comments applied, for example those of a HIPAA-ready Enterprise plan. Attesting again to the control can also delete this written answer, provided the save is not refused. An organization that might need the comment should get in touch with its Anthropic account team before doing either.